**Q: I usually write snake_case, so I was going to call my plugin agent `Code_Reviewer`. Names are pretty free-form there, right?**

They aren't, and that name breaks two rules. The agent naming rules in the create-cowork-plugin component schemas (Anthropic's anthropics/knowledge-work-plugins repository) allow only lowercase letters, numbers and hyphens, so the capitals and the underscore both have to go. Underscores, spaces and special characters are explicitly ruled out. A name must also be 3-50 characters long, and it must start and end with an alphanumeric character, which means that a hyphen cannot be the first or last character. The sample agent's name, `code-reviewer`, satisfies every one of these rules.